**Q: I'm putting Zoom meetings inside an Android app with Claude's help. Does the Zoom plugin include any troubleshooting notes for Android?**

It does. The partner-built Zoom plugin for Claude, kept in the GitHub repository anthropics/knowledge-work-plugins, has an Android "Common Issues" page inside its meeting-sdk skill, at `partner-built/zoom-plugin/skills/meeting-sdk/android/troubleshooting/common-issues.md`. That page deals with four Zoom Meeting SDK problems. The first is initialization that succeeds while the join fails immediately. The second is an integration that works in the sample but fails in your own app. The third is instability in a custom UI, and the fourth is breakage caused by version drift. Each problem comes with three short checks to work through.